**Has Anthropic written anything about using Claude for layouts that adapt to phones, tablets and desktops?**

Yes. Anthropic published the article "Build responsive web layouts" on claude.com on October 10, 2025. It is listed under two products, Claude apps and Claude Code, and its subtitle states the aim: "Generate responsive designs that work across all devices, without the trial and error." The article first reviews how developers usually handle responsive design: hand-written media queries, device testing, framework utilities and browser debugging. It then describes using Claude.ai in the browser to generate layouts and Claude Code, a command-line tool, to refactor responsive layouts in existing codebases. The listed reading time is 11 minutes.